Prompt injection is the reason to give self-hosted Claude Managed Agents sandboxes on Kubernetes as little network as their commands can run with: an injected agent can be made to send data to any reachable address. The default reaches only your servers and the dispatcher, with no DNS server, and is called `closed`. Listed hosts become reachable through the egress gateway in `gateway`. A DNS server and the public internet become reachable in `publicInternet`. You make the choice with `egress.mode` in `cma-values.yaml`.